A developer looking for the API in which tool calls are governed by `auto`, `always_ask` or `always_allow` will find these permission policies always on in one supported API. They apply across the agent toolset, MCP toolsets and custom tools, and the whole feature is still in beta on every model. That API is Managed Agents, the API for Claude Managed Agents, used with the beta header `managed-agents-2026-04-01`.